**Q: I'm reviewing a pull request that adds mid-conversation effort switching to our Claude integration. What should I verify is there?**

Check three things, since the per-message effort beta on the Claude API requires all of them.

1. `messages` gains a new entry with `role: "system"`, empty `content`, and the target level in `output_config.effort`:

```json
{"role": "system", "content": [], "output_config": {"effort": "low"}}
```

2. The request sends the beta header value `mid-conversation-output-config-2026-07-01`. With the Amazon Bedrock InvokeModel API, that value goes in the `anthropic_beta` array of the request body instead.
3. The top-level effort value is identical to what earlier requests sent. If the diff changes it too, the change can invalidate all or part of the prompt cache.

Confirm as well that the model supports the feature, as Claude Opus 5.5 does.